**Q: One-time codes die after a single attempt, as far as I know. So a Linked billing exchange refused for a missing default workspace means starting over?**

Not in this case. In Linked billing (a Claude Platform beta), your back end finishes linking by exchanging a one-time code for a connection to the customer's organization. When that exchange fails with `unauthorized_client` because the app lacks a default workspace, the refusal leaves the code unused.

Open the app's **Client authentication** tab in the Claude Console, choose a default workspace under the operator service account, click **Save**, and send the same code again. The retry has to happen within the code's 5 minutes. A saved change can take a few minutes to reach `auth.claude.com`, so set the workspace promptly.